The citation and data accuracy items in the initiating-coverage skill's quality checklist (Anthropic's anthropics/financial-services repository) cover how an initiation report is sourced and whether its numbers hold. All figures and tables need source lines, and Claude tests 5-10 random hyperlinks to verify they work. Numbers must match the financial model exactly, revenue figures must be consistent across tables and text, and the price target must match the valuation analysis. Growth rates have to be calculated correctly, and percentages sum to 100% where applicable.